Having GitHub merge a pull request for you from a Claude Code session in Claude Desktop depends on one repository setting: auto-merge has to be allowed on GitHub, or the Desktop option won't switch on. For local, SSH, and WSL sessions the merge that Desktop asks for is a squash merge. There are two exceptions, namely a repository that disallows squash merging and a base branch with a merge queue. The option that enables GitHub's auto-merge is **Merge when ready**.